# Worked example: sizing the stop timeout for a 10-minute deferred shutdown

A team runs Claude Code self-hosted runners (public beta, Team and Enterprise plans) under Docker Compose. They want a restarting runner to keep its sessions for ten minutes before draining, so they add `--defer-shutdown-max-min 10`, which needs Claude Code v2.1.238 or later. The stop timeout, meaning how long the supervisor waits after `SIGTERM` before killing the runner, now has to cover three periods.

| Period | Default settings | With `--drain-wait-sec 120` |
|---|---|---|
| The `n` minutes | 600 s | 600 s |
| Post-release grace | 75 s | 135 s |
| Drain | up to 80 s | up to 200 s |
| Minimum stop timeout | 755 s | 935 s |

The post-release grace runs from the end of the `n` minutes until the runner drains its remaining sessions, which the control plane then requeues immediately. It is 75 seconds unless `--drain-wait-sec` exceeds 60 seconds, in which case it becomes that value plus 15.

The relevant lines at default settings:

```yaml
    command:
      - self-hosted-runner
      - --environment-secret-file
      - /run/secrets/environment-secret
      - --capacity
      - "4"
      - --base-dir
      - /workspace
      - --defer-shutdown-max-min
      - "10"
    stop_grace_period: 755s
```

Check the arithmetic against the runner's startup log, which prints the sum after `Size the stop timeout to at least`. On Kubernetes the same number goes in `terminationGracePeriodSeconds`.

A timeout that is too short costs the sessions still on the runner their `post-session` lifecycle hook. A hook that has already started is exposed too: when `terminationGracePeriodSeconds` expires, Kubernetes sends `SIGKILL` to the whole container, and cgroup-wide kills of that kind reach everything despite the hook's separate process group. If the platform can't wait the full sum, remove `--defer-shutdown-max-min` and let the runner drain on the first signal.